Putting a whole JSON document where a bearer token should go breaks a request to the Claude API: the caller sees either an empty response or an HTTP/2 protocol error. This mistake happens when the credential-printing command of `ant`, the API's command-line tool, is used in a header without any flag.

```sh
# Wrong: inserts the full credentials JSON
-H "Authorization: Bearer $(ant auth print-credentials)"

# Right: inserts only the OAuth token
-H "Authorization: Bearer $(ant auth print-credentials --access-token)"
```

The fix is the `--access-token` flag, which should always be present when building a header.